Forty listings in a wedding venue directory are still blank after Claude's bulk write-up, and the log is silent about them. The Java importer only handles answers that arrived.

A Message Batches API request can end in three ways besides success: errored, canceled or expired. The Java SDK gives each outcome its own accessor on `response.result()`, checked with `ifPresent` while reading `resultsStreaming(batch.id())`:

```java
String id = response.customId();
response.result().errored().ifPresent(failed ->
    System.out.println(id + " failed: " + failed.error().error()));
response.result().canceled().ifPresent(canceled ->
    System.out.println(id + " was canceled"));
response.result().expired().ifPresent(expired ->
    System.out.println(id + " expired, resubmit"));
```

For an errored request, `failed.error().error()` supplies the details. An expired request should be resubmitted, so the importer can gather those venue IDs and send them again. With these branches added, every blank listing gets a logged explanation.